The pre-flight checklist for anthropics/claude-code-playground, `_template/PREFLIGHT.md`, requires two lines at the top of every code file in an entry:

```
Copyright <year> Anthropic PBC
SPDX-License-Identifier: Apache-2.0
```

They are written in the comment syntax of that file type and placed after any shebang line (the first line of a script that names its interpreter). Formats that have no comment syntax, such as JSON, are exempt.